**We only ask Claude Opus 5.6 coarse things like "is there a dog in this photo?" Are full-size uploads wasteful?**

They can be. Claude Opus 5.6 is a high-resolution model (Claude 4.7 and later), and an image can take up to roughly three times as many visual tokens there as on a standard-tier model. A 3840x2160 px photo, for instance, uses 4,784 tokens versus 1,560.

That extra fidelity is meant for computer use, screenshot understanding and dense documents. If your task doesn't need it, downsample the photos before sending and your token cost drops. Resizing ahead of upload is also preferred for minimizing latency, and it simplifies coordinate-based workflows, such as asking for bounding boxes.